**Keeping the shared lists and guarding the appends**

One way to fix a scraper's race condition leaves `self.results` and `self.failed_urls` as ordinary Python lists and protects each write to them. The constructor gains a lock, and both appends move inside a block that holds it:

```python
import threading

class WebScraper:
    def __init__(self, max_workers: int = 10):
        self.max_workers = max_workers
        self.results = []
        self.failed_urls = []
        self.lock = threading.Lock()
```

In `scrape_urls()`, the appends then sit under `with self.lock:`. Claude Sonnet 4.6 (`claude-sonnet-4-6`) presents this traditional thread-lock technique as Option 1 of three, not its recommended one, in the Claude Cookbook memory tool tutorial from May 22, 2025.